An agent can call a service with a real API key it has never seen. In Claude Managed Agents (beta), the sandbox holds an opaque placeholder, and the true secret is swapped in as the outbound request leaves, at egress. This works for clients that put the secret value verbatim into the request, including CLIs, SDKs or direct API calls authenticating through an environment variable. The vault credential type is `environment_variable`, keyed by `secret_name`, and it is not yet available with self-hosted sandboxes.